**`gcp_project_controlled_by_another_organization`**

`gcp_project_controlled_by_another_organization` is an error code in the Claude API beta reference, returned with HTTP status 409. It means that a different organization has data controls turned on for this Google Cloud project, or turned them off recently. The error message says how long to wait. The error's `details` field has the type `BetaGCPProjectControlledByAnotherOrganizationErrorDetails`, an object that holds one field:

```
error_code: "gcp_project_controlled_by_another_organization"
```